**Q: We run Claude Code behind a gateway, and when a response stream breaks partway through, some tools get executed twice. What should I look at?**

Look at the non-streaming fallback. When a streaming request fails mid-stream, Claude Code falls back to non-streaming, and a proxy or gateway can cause that fallback to produce duplicate tool execution. Setting the environment variable `CLAUDE_CODE_DISABLE_NONSTREAMING_FALLBACK` to `1` disables the fallback, and this is the situation where it's useful.

To apply it on every launch, put it under the `env` key in `~/.claude/settings.json`:

```json
{
  "env": {
    "CLAUDE_CODE_DISABLE_NONSTREAMING_FALLBACK": "1"
  }
}
```